Haiku appears in the titles of three Claude system cards, the documents in which Anthropic describes its models in detail. The Claude Haiku 5.5 System Card is at https://www.anthropic.com/document/claude-haiku-5-5-system-card. The Claude Haiku 4.5 System Card is at https://www.anthropic.com/claude-haiku-4-5-system-card. Claude Haiku 3.5 shares its card with Claude Sonnet 3.5, and that joint document is a PDF at https://www-cdn.anthropic.com/c7822cdc35ad788ec87e14b3a9d45010f1f86c38.pdf.